Suppose a company serves Claude through Amazon Bedrock to end customers A and B, and both use customer-controlled storage for retained prompts and responses. If an issue arises with A, Anthropic can isolate it from B because the two never share a project. Each has its own Bedrock project inside the company's AWS account, linked to its own user profile in the company's Anthropic organization, and that profile tells Anthropic which end customer it is. This one-project, one-profile layout is how an Enterprise Frontier Safeguards (EFS) platform isolates its end customers.